**Why can't I find a federation rule's claim conditions in the creation event?**

*I assumed the Compliance API event for a new OIDC federation rule would contain the whole rule, but I see nothing about which token claims it matches. Is my parser dropping fields?*

Your parser is probably fine, because those details aren't in the event. `platform_federation_rule_created`, returned by `GET /v1/compliance/activities`, records the creation of an OIDC federation rule. Such a rule allows tokens from a federation issuer (a registered external identity provider) to authenticate as a service account, a user or an OAuth app.

A rule may additionally match on token claims or on a condition expression, and the creation event includes neither. Missing claims in the event therefore don't show that the rule has no such conditions.